**Worked example: one classifier on Claude Haiku 4.5, four requests**

A developer calls Claude Haiku 4.5 through the Claude API on version `2023-06-01`. This model doesn't think when the `thinking` field is absent.

*Request 1: thinking off.*

```json
{"model": "claude-haiku-4-5-20251001", "temperature": 0.2, "top_k": 20}
```

These values are accepted. Without thinking, Claude Haiku 4.5, Opus 4.5, Opus 4.6 and Sonnet 4.6 allow `temperature` and `top_p` anywhere from 0 to 1 and `top_k` of 0 or more, and `top_k` may be paired with either of the others.

*Request 2: `top_p` added.* Adding `"top_p": 0.9` beside `temperature` returns a 400 error. The two can't share a request, even at their defaults. That holds for these four models, for Claude 4.7 and later models, and for Claude Mythos Preview.

*Request 3: thinking on.* The developer removes `top_p` and enables thinking, and the API again returns a 400 error. With thinking, the four models restrict `temperature` to 1 and `top_p` to 0.95–1, and they take no `top_k`. Removing `temperature` and `top_k` fixes it.

*Request 4: prefill.* The developer ends the conversation with an `assistant` message to start Claude's answer, which is called prefill. On Claude Haiku 4.5 the API serves the request, but with thinking off. On Claude 4.6 and later models or Claude Mythos Preview, the prefill would be rejected.

*Later upgrade.* On API version `2026-10-21`, even Request 1 fails with a 400 error, because no model accepts `temperature`, `top_p` or `top_k` there.